# Three PptxGenJS Chart Examples in the fsi-strip-profile Skill, Compared

The fsi-strip-profile skill belongs to the investment-banking plugin in Anthropic's anthropics/financial-services GitHub repository. It builds strip profiles, which are company profiles of one to four slides for pitch books, deal materials and client presentations. The skill includes code examples for three charts written with PptxGenJS, the library it uses to create the slides. All three follow one call pattern, `slide.addChart(pptx.charts.TYPE, [{ name, labels, values }], options)`, and all three are filled with sample data. They differ in chart type, position and options.

| | Horizontal bar | Pie | Line |
|---|---|---|---|
| Chart type | `pptx.charts.BAR` | `pptx.charts.PIE` | `pptx.charts.LINE` |
| Sample subject | Revenue by region | Product mix | Revenue trend and forecast |
| Intended place | Bottom-right quadrant of a 4:3 slide | Bottom-right quadrant of a 4:3 slide | Full width, subsequent slides |
| Position (inches) | `x: 5.0, y: 4.1, w: 4.5, h: 3.0` | `x: 5.0, y: 4.1, w: 4.5, h: 3.0` | `x: 0.3, y: 1.2, w: 9.4, h: 5.5` |
| Distinctive options | `barDir: 'bar'`, `showValue: true`, `dataLabelFormatCode: '$#,##0.0B'` | `showPercent: true`, `showLegend: true`, `legendPos: 'r'` | `showValue: true`, `lineSmooth: true` |
| Label size | 10pt | 10pt | 11pt |
| Title | 12pt bold | 12pt bold | 14pt bold |

The bar example pairs `pptx.charts.BAR` with `barDir: 'bar'` to produce horizontal bars, and it prints formatted values on them. The pie example colors its slices from a `chartColors` array of hex codes, `['FF6B35', '2C2C2C', '4A4A4A']`, for a three-slice sample. The line example occupies a much larger area than the two quadrant charts, and its labels and title are set in larger type.